**Unset credentials or a missing package can stop an MCP server**

If a token was never set, or an `npx` command names a package that doesn't exist, a Model Context Protocol (MCP) server configured in the Claude Agent SDK may be unable to connect. The same can happen when Node.js is absent from your PATH for an `npx` server, or when a stdio server's `env` field differs from what that server expects. Confirm credentials, `env` values, the package and PATH. These setup problems are common reasons for the server to report the status `"failed"`.